**Decision guide: which Dagster+ MCP tools fit a monitoring question**

Dagster+ MCP, a plugin for Claude, includes tools for metrics and tools for alert policies in a Dagster+ deployment. This guide sorts them by the subject of the question that a user brings to the conversation.

**When the question is about metrics,** the tool names indicate the scope. The plugin offers `get_asset_metrics` and `get_asset_selection_metrics` on the asset side, `get_job_metrics` for jobs, and `get_deployment_metrics` for the deployment. A separate tool, `get_deployment_info`, is also named for the deployment but is not one of the four metrics tools.

**When the question is about existing alert policies,** five tools have names that start with `get` or `list`. They are `list_alert_policies`, `get_alert_policy`, `get_alert_policies_for_job`, `get_alert_policies_as_document` and `get_alert_policy_notifications`.

**When the user wants to change alert policies,** two tools apply. One is `create_or_update_alert_policy`, whose name covers both creating and updating, and the other is `delete_alert_policy`. Together with the five above, they bring the alert policy group to seven tools.

**When the findings call for a response,** creating an alert policy is one of three actions that Dagster+ MCP makes available directly in the conversation with Claude. The other two are materializing assets and launching or rerunning work. The plugin's marketplace listing presents all three as steps taken on the basis of what the user has found.